**Tool search with the Anthropic Python SDK**

`anthropic.Anthropic()` creates the client, and `client.messages.create` sends a `tools` list that combines the regex tool search tool with tools marked `"defer_loading": True`, such as `get_weather` or `search_files`. Deferred tools load only once `claude-opus-5-6` discovers them.

```python
client = anthropic.Anthropic()

response = client.messages.create(
    model="claude-opus-5-6",
    max_tokens=2048,
    messages=[{"role": "user", "content": "What is the weather in San Francisco?"}],
    tools=[
        {"type": "tool_search_tool_regex_20251119", "name": "tool_search_tool_regex"},
        {
            "name": "get_weather",
            "description": "Get the weather at a specific location",
            "input_schema": {
                "type": "object",
                "properties": {"location": {"type": "string"}},
                "required": ["location"],
            },
            "defer_loading": True,
        },
    ],
)
```